"Model Context Protocol" (MCP) is the seventh module of the Claude Academy course "Claude with Google Cloud's Vertex AI". It starts with Introducing MCP, MCP clients and Project setup. The lessons that follow are Defining tools with MCP, The server inspector, Implementing a client, Defining resources, Accessing resources, Defining prompts and Prompts in the client. An MCP review and a quiz close the module.